The beta header `managed-agents-2026-04-01` must accompany requests that use event deltas, the live response text previews in Claude Managed Agents. It matters visibly for session thread endpoints, which are beta-gated: without a managed-agents beta header they don't exist. A request to `GET /v1/sessions/{session_id}/threads/{thread_id}/stream` that carries no such header at all therefore receives a 404 on the stream URL.